**Q: How do I tell whether the agent has actually gotten to my message or it's still waiting in line? Using Claude Managed Agents.**

Read `processed_at` on the event as it appears on the session stream. For a `user.message` or `user.interrupt` that you sent, `null` means the event is queued behind earlier ones. An ISO 8601 timestamp means it was processed, and the value marks when processing finished.

```ts
if (event.type === 'user.message' && event.processed_at == null) {
  // still queued
}
```

That TypeScript check goes inside your loop over the stream. Not every client-sent type passes through the `null` state: `user.define_outcome`, `user.custom_tool_result` and `user.tool_result` are processed on receipt and arrive already timestamped. A `user.interrupt` sent while the session is paused at its budget never appears.